Two engineers at a music-streaming startup audit separate evals for features built on the Claude API. The one covering playlist descriptions finds nothing wrong and feels pressure to pad the report. The one covering lyric search has noted every imperfection and plans to send the lot.

Neither report needs that. An eval audit that finds nothing wrong is a valid result, so the first engineer says that things are fine and manufactures no concerns. The second asks what decision the eval supports, in this case a choice between two prompts, and reports the handful of findings that matter for it. Listing every deviation from an ideal eval would bury those few. Among the ones kept, anything likely to make the numbers actively misleading goes first, backed by a file, function, case ID or transcript line.